Every morning, someone at a furniture retailer logs in to scroll through yesterday's sessions from the delivery-scheduling agents, hunting for anything dangerous. The team runs self-hosted Claude Managed Agents and would rather be told when something is wrong than go looking for it.

Risk detection is the feature that does this. It sends an email in two cases: when its daily check finds new high-risk sessions, and when it pauses an agent. Those messages leave through an SMTP server, so the self-hosted Claude Managed Agents server has to be connected to one.

The order of the work matters. Email comes first, and risk detection is turned on for the agents only afterward. The team configures email a single time, on the server itself, and then enables risk detection for the delivery-scheduling agents.